Whether an automated review from Anthropic's code-review plugin appears on GitHub depends on one argument. By default the findings reach only the terminal, where a clean result reads "No issues found. Checked for bugs and CLAUDE.md compliance." Posting happens on request and takes one of two forms: inline comments if issues were found, or a summary comment sent with `gh pr comment` if none were. The argument is `--comment`, passed to `/code-review` from anthropics/claude-plugins-official.

```bash
/code-review [--comment]
```